**What happens when a paused routine is triggered through the API**

Firing a paused Claude Code routine (a saved prompt, repositories and connectors on Claude Code on the web) over HTTP gets rejected. So does a request whose `text` body field, the freeform context for the run, goes past 65,536 characters, and so does one that omits the `anthropic-version` header or sends an unsupported version. All three mistakes lead to the same result from the experimental routine fire endpoint: HTTP status 400 with the error type `invalid_request_error`. A caller who sees it should check the header, the length of `text`, and whether the routine is paused.